A two-person team selling running gear usually learns about a sales dip days late, then scrambles to find the cause. They would prefer to start each day already knowing what changed. Triple Whale's Agent Library, described in Anthropic's case study, is built for that. It is a set of pre-built, customizable Claude-powered agents covering acquisition, retention, website conversion and business operations. A brand picks agents, adapts them, and schedules them to run at different cadences, so fresh insights arrive without manual effort. The case study says scheduling changes the pattern of work: instead of investigating issues reactively, brands receive proactive morning briefings with fresh insights across the business, which lets a team spot opportunities and address problems before they escalate.